Entries in `plugin_ids` record what is listed on a Claude Tag Bundle, which isn't always what loads into Claude's Slack sessions. The list returned by the beta Claude Tag API (Claude Enterprise organizations only) can hold plugins that don't load, and deleted plugins are one example. Such entries need no special cleanup before a change: an update, which replaces the Bundle's whole list, may include them again as they were read.